An approval request for a contract issue should lay out four things: the contract's wording, the playbook's position, the options along with a recommendation, and the date by which a decision is needed. It should also go to a named person or role, because "legal leadership" is not specific enough. Claude is given both requirements by escalation-flagger, a skill that Anthropic publishes in the commercial-legal plugin of its claude-for-legal repository on GitHub.